**Which SDK method previews prompt size with clearing rules applied? Python.**

Use `client.beta.messages.count_tokens`. The Claude API's token counting endpoint supports context management, so it can report how many tokens a prompt will use after context editing is applied. Context editing is in beta, so pass `betas=["context-management-2025-06-27"]` along with `model`, `messages` and the same `context_management` shape that a message request takes, an object with an `edits` array.

```python
response = client.beta.messages.count_tokens(
    model="claude-opus-5-6",
    messages=[{"role": "user", "content": "Continue our conversation..."}],
    betas=["context-management-2025-06-27"],
    context_management={
        "edits": [
            {
                "type": "clear_tool_uses_20250919",
                "trigger": {"type": "input_tokens", "value": 30000},
                "keep": {"type": "tool_uses", "value": 5},
            }
        ]
    },
)
```

This call previews a Claude Opus 5.6 prompt with tool result clearing set to start past 30,000 input tokens and keep 5 tool uses.